**Q: To validate our move to Claude Sonnet 5.6, I ran saved conversations through a batch and saw zero errors. Does that mean our history handling passes?**

Not necessarily, because a batch can hide this failure. When a thinking block is sent back to Claude Sonnet 5.6, the API runs a prefix check, verifying that the system prompt, tools and all earlier messages ahead of the block haven't changed. By default, a batch item that fails the check returns no error, and the API can drop the thinking blocks that failed.

Rerun the test with Messages API requests outside a batch. There, a failing request returns a "bound to a different conversation" 400 error by default, which exposes code that edits earlier turns.